Setting `jwks.discovery_base` on an issuer in `discovery` mode stops Anthropic from fetching `issuer_url` in Claude Platform's Workload Identity Federation. The `inline` and `explicit_url` modes for the JSON Web Key Set (JWKS) have the same effect. In all three cases `issuer_url` is only compared, as a string, with the JWT's `iss` claim, so it may contain an internal hostname or a non-standard port. URLs that Anthropic does connect to still have to meet the URL constraints.